**Decision guide: matching a need to a Bondery skill**

According to its listing at claude.com/marketplace/plugins/bondery, the Bondery plugin for Claude is a personal relationship manager (PRM) for the people who matter, built for briefing yourself before a meeting, getting to know someone, saving a conversation and knowing who to reach out to. Four situations and their matching skills follow.

**You have just installed the plugin, or you want to know what Bondery is or can do.** Run onboarding. It introduces Bondery along with the skills available to you.

**You are about to meet someone and want depth.** Choose get-to-know, a read-only skill that does deep research on one person from what Bondery holds. You get what they do, what the two of you have in common and who you both know.

**You have no particular person in mind and want to plan the week.** Pick reach-out, which is also read only. It shows who to contact this week and keeps overdue keep-in-touch contacts in one list and upcoming important-date reminders in another.

**You want to pass someone's details along.** Use share-person, which emails a contact card to one or more people. It needs Full access, shows a preview of the fields first and waits until you confirm the recipients and the fields.